**Q: Total beginner with Claude and C#. I want to pass in search results and also look at response headers. Which of the two `MessageCreateParams` classes should I pick?**

Pick the one in `Anthropic.Models.Messages`. The Claude API C# SDK has two client paths: `client.Messages.*` with non-beta types, and `client.Beta.Messages.*` with types from `Anthropic.Models.Beta.Messages`. Each namespace defines its own `MessageCreateParams`, and the class has to match the path you call.

Search results and request and response headers are both non-beta, so they use `client.Messages.*`. The same is true of vision, citations and mid-conversation system messages. None of these needs the beta client path, so these two imports get you started:

```csharp
using Anthropic;
using Anthropic.Models.Messages;
```